**Manual loop, no tool runner, browser and computer toolsets both loaded. Which object builds the result for each call?**

The instance whose name matches the call. In the Claude Python SDK, compare the call's `toolset_name` with each instance's `toolset_name`, then answer through `tool_result` on the one that matches. In the TypeScript SDK, the instance property is `toolsetName` and the method is `toolResult`, while the field on the call itself is still `toolset_name`.

The value is `browser` or `computer`. Both toolset classes are in beta. Routing isn't the only thing the tool runner would have handled: your loop also tracks failed calls for each toolset separately in every turn, and answers a skipped call with that toolset's own text.